Two engineers building a heating and cooling sizing assistant disagree. One wants lower input costs per message, and the other wants more room for long equipment specifications. Both are looking at the reasoning that Claude carries forward from earlier replies.

Thinking block clearing (`clear_thinking_20251015`), a context editing strategy in beta on the Claude API, turns their argument into one parameter, `keep`. Thinking blocks that stay in context preserve the prompt cache, which allows cache hits and lowers input token costs. Clearing them frees context window space but invalidates the cache at the point where the clearing happens.

```python
# Favor cache performance
{"type": "clear_thinking_20251015", "keep": "all"}

# Favor context window space
{"type": "clear_thinking_20251015",
 "keep": {"type": "thinking_turns", "value": 1}}
```

Whichever edit matches the priority goes into `context_management["edits"]` on `client.beta.messages.create(...)` in the Python SDK, with `betas=["context-management-2025-06-27"]`.